**I noticed that MCP's stdio setup executes commands. That's a vulnerability I should report, right?**

Not in itself. The Model Context Protocol (MCP) project treats stdio command execution as intentional behavior rather than a vulnerability. The same holds for denial of service by a stdio peer, server side effects, and LLM-driven tool invocation. These four are described in the project's security policy, SECURITY.md, in the `modelcontextprotocol/modelcontextprotocol` repository on GitHub. Read it before filing any vulnerability report: it says what to include in a report, describes the trust model, and lists what remains in scope. If your finding is in scope, file it as a private advisory on the affected repository, never in a public issue, discussion or pull request.